Path 1 of the tax-season-organizer skill, in Anthropic's Small Business plugin, is the quarterly estimated tax summary. It has eight sections in a fixed order:

1. Header
2. YTD (year-to-date) snapshot
3. Self-employment tax
4. Federal income tax estimate
5. Total estimated annual liability
6. Quarterly payment
7. Safe harbor note
8. Assumptions

The plugin does not provide tax advice, and the summary is prepared for review by the owner's accountant.